**We run a screen-control agent on both Amazon Bedrock and Microsoft Foundry. Which computer use tool should we declare for Claude Fable 5.2 and Claude Mythos 5.2?**

Both models support computer use through the `computer_toolset_20260801` toolset. The earlier tool, `computer_20251124`, works only on Amazon Bedrock. On every other platform, Microsoft Foundry included, a `tools` entry of that type returns a 400 error.

Outside Bedrock, drop the beta header, declare the toolset with no `name` or display dimensions, and update your agent loop for it:

```json
{"type": "computer_toolset_20260801"}
```

Your Bedrock deployment can keep the earlier tool. With the InvokeModel API, send `computer-use-2025-11-24` in the `anthropic_beta` array of the request body.